**The `/commercial-legal:review` skill: purpose, inputs and output**

The Commercial Counsel plugin (commercial-legal) in Anthropic's claude-for-legal GitHub repository includes a skill named `review`, invoked as `/commercial-legal:review`. It takes an inbound vendor agreement, non-disclosure agreement (NDA) or SaaS subscription and checks it against the playbook, the team's own recorded contract positions. The skill acts as a router: it picks among vendor-agreement-review, nda-review and saas-msa-review, then integrates their output into a single memo.

Requests such as "review this contract", "check this MSA", "is this NDA okay" or "look at this SaaS agreement" are its intended triggers, as is attaching an inbound agreement. The document can arrive as a file path, a Drive link, a contract lifecycle management (CLM) ID or pasted text. When none is supplied, the skill tells Claude to ask.

```
/commercial-legal:review vendor-msa.pdf
```

The first step is loading the playbook from `~/.claude/plugins/config/claude-for-legal/commercial-legal/CLAUDE.md`. A file that still holds placeholders halts the review, and Claude is told to prompt the user to run `/commercial-legal:cold-start-interview`, since the playbook has to be learned before anything can be reviewed against it.

Routing depends on titles. Before reading the body, Claude is instructed to pull out the main agreement title and every exhibit, schedule, addendum and attachment title. Body keywords alone are not to be relied on: a 40-page Master Services Agreement (MSA) with "confidential" throughout is not an NDA.

The result is a full review memo in the format of the chosen skill. The routing decision is logged at the top, followed by deviation-by-deviation analysis, specific redline language and a named approver. The memo is saved wherever the House style section of the plugin's CLAUDE.md says work product goes. Like every output of the plugin, it is a draft for attorney review and not a legal conclusion.